Piping a Claude API response into `jq` is one way to keep only the fields that matter, but it adds a second tool to every command. Developers who send requests with the `ant` CLI, the Claude API's terminal client, can skip that tool. Field selection is part of the CLI itself, through the query option named `--transform`.